Reviewers drawn from your own staff take over Safety Cases when Anthropic Human Review is off. On Claude Platform on AWS, one setup step for the Enterprise Frontier Safeguards beta needs it off. That step can also leave Access Transparency, which logs Anthropic personnel access to the data it covers, on for good. Both effects come from using your own bucket, known as customer-owned storage.